**Two paths for creating a Claude skill**

A Claude skill, a reusable playbook that teaches Claude a workflow, can be created in two ways. The first is writing the skill's files yourself, which gives full control over structure and implementation. The second is a conversation with Claude: you describe your process naturally, and Claude handles the formatting and structure. The conversational path opens Skills to anyone, whatever their technical background.